Every hour, a job at a laundry-pickup startup fetches the newest signed statement about Anthropic's access-event history, confirms the signature, prints "history intact" and discards the statement.

The message claims more than the job checked. In Claude Platform's transparency log (beta, part of Access Transparency for eligible customers), that statement is a checkpoint. A signature by a key listed in Anthropic's published key fingerprints proves one thing: the checkpoint came from Anthropic's log.

Showing that history was not rewritten takes a second check, a consistency proof from the checkpoint saved on the previous run. It demonstrates that the newer checkpoint is an append-only extension of the older one, with nothing between them removed or changed.

The protection against a rewritten history comes from the checkpoints the startup keeps. The job should store its last verified checkpoint durably and verify consistency from it on the next run.